Building a code-review agent for JavaScript projects, a developer specifies the libraries its container should have and restricts outbound traffic. To let installs through, he adds the registry's hostname to the list of permitted hosts. The request still comes back with a 400.

In Claude Managed Agents, an environment is the reusable template that defines an agent's container, including its `packages`. Under `limited` networking, the deny-by-default policy, using `packages` requires `allow_package_managers: true`. Without it, the request fails with a 400. Listing the package registry in `allowed_hosts` is not enough to satisfy this requirement.

The fix is to set the dedicated field, which defaults to `false` and permits registries such as PyPI and npm:

```json
{
  "networking": {
    "type": "limited",
    "allow_package_managers": true
  }
}
```

With that field set, the environment meets the networking condition for `packages`.